MCP tunnels on Claude Platform connect Claude to a private MCP server, meaning a server whose tools Claude can call but which has no public address. Claude's calls arrive through the tunnel, so nothing on the developer's side has to listen on a public port. The feature is in research preview, and a developer must request access at https://claude.com/form/mcp-tunnels before trying it.